**`/ultraplan` in Claude Code (removed)**

`/ultraplan <prompt>` has been removed from Claude Code. When it existed, the command sent a planning task to a cloud session so that you could review it in your browser. The replacement is plan mode. Before a large change, running `/plan` has Claude write a plan.

```
/plan
```